**The enum field as a label list**

An enum field in a tool definition holds a fixed set of allowed values, and for classification on Claude Platform those values can be the valid labels. This is one of two replacements for a prefill, the partial assistant message formerly used to steer Claude toward a label. The other is structured outputs, which makes the response follow a given schema. Both matter for Claude 4.6 and later models and Claude Mythos Preview, where prefill on the last assistant turn returns a 400 error.